**Q: Our agent was written for older Claude models. I assumed `prompt-audit` would catch everything outdated, including our context management code. Will it?**

It covers only part of that. The `/claude-api` skill bundled with Claude Code splits the work between two subcommands.

`/claude-api prompt-audit` looks at instructions. It flags ones written for older models in your prompts, skills and tool descriptions, and it needs Claude Code v2.1.221 or later.

`/claude-api harness-audit` looks at code. It flags context management and other agent harness code written for older models, and it needs v2.1.335 or later.

Each of them proposes its fixes as a diff. For an older agent with both dated prompts and dated context management, run both subcommands at the Claude Code prompt.